Lena, a data engineer, wants to check that her company's new restrictions work. At the Claude Code prompt she types an exclamation mark followed by a command that writes to her home folder. The write succeeds, and she starts a bug report.

Nothing is broken. Commands a developer types after `!` run unsandboxed in most sessions, so they can fall outside an organization's Bash sandboxing policy, which limits where Claude's shell commands write and which hosts they reach.

For a valid test, Claude must run the command. Lena opens a project folder other than her home folder and starts:

```
claude --permission-mode manual
```

She asks Claude to run `touch ~/sandbox-probe` and approves it. With the policy in force, it fails with `Read-only file system` on Linux and WSL2, or `Operation not permitted` on macOS.